Priya maintains build scripts on a Windows laptop and has just enabled the PowerShell tool in Claude Code, which lets Claude run PowerShell commands. She already knows that Claude Code watches Bash `rm` commands aimed at critical paths, and she wonders whether a delete written the Windows way slips past that protection, or whether she must build a guard herself.

PowerShell deletes have their own coverage. With the PowerShell tool enabled, Claude Code checks `Remove-Item` and four `cmd` built-ins: `rd`, `rmdir`, `del`, and `erase`. These checks are separate from the critical-path list used for Bash `rm`, so Priya shouldn't predict a PowerShell outcome from the Bash rules. `Remove-Item` is judged by its target. The `cmd` built-ins are denied by default when aimed at a system path such as `C:\Users`, a check that requires Claude Code v2.1.283 or later.